Presentation, sequencing and workflow logic should be left to skills, and connectivity to the Model Context Protocol (MCP), according to Anthropic's article "Extending Claude's capabilities with skills and MCP servers" (December 2025). The advice guards against a case such as a skill calling for markdown tables while the MCP server calls for JSON, which leaves Claude guessing about the right format. Anthropic tells builders who combine the two to watch for these conflicting instructions.